**Design note: putting a message queue behind MCP events**

*Context.* An organization already runs Kafka and wants high-availability delivery of events from an MCP server to its agents. The server implements SEP-3415, the Events Extension (created 2026-10-05, Final), whose text records the accepted design while the current specification remains authoritative.

*Constraint.* SEP-3415 defines no binding for Kafka, nor for SQS, MQTT, Pub/Sub or other queue systems.

*Approach.* Deploy an MCP proxy between the server and the agents. The proxy receives events through one of the three delivery modes: poll (`events/poll`), push (`events/stream`) or webhook (`events/subscribe`). It writes them to the organization's queue, and the client consumes them with the queue's native client. The protocol stays transport-agnostic, and any intermediary can be used.

*Limits inherited from the extension.* Guaranteed delivery is out of scope for SEP-3415. The proxy also cannot request events that predate its subscription, since cursors, the opaque markers for resuming after a disconnect, stand for "now" and forward.

*Payload handling.* Queues, logs and buffers are places where PII in an event could be exposed, which is one reason servers send only triage fields such as sender, subject and ID and leave full content to tool calls on demand. A payload read from the queue is still untrusted data that may contain prompt injection, and the client sanitizes or sandboxes it before passing it to the LLM.

*Not covered here.* How a consumed event gets back into the model is left to the client. SEP-2495 (Event-Driven Tool Invocation) is the complementary proposal that addresses how a server-pushed event re-enters the LLM.